The night before launch, Mei is reviewing a teammate's Zoom chat app. She wants to be sure that the addresses used for signing users in and obtaining access are the right ones for production, and she needs something exact to compare against.

Two items in the "Quick Prod Checklist" answer her. The checklist belongs to the deployment troubleshooting guide in the team-chat skill of the Zoom plugin, a partner-built Claude plugin in Anthropic's knowledge-work-plugins repository. For a Zoom Team Chat integration, it says to confirm both OAuth addresses, OAuth being the authorization flow the app uses. The token endpoint should be:

```
https://zoom.us/oauth/token
```

The user OAuth authorize URL should be:

```
https://zoom.us/oauth/authorize
```

Mei can search the app's production configuration for both values and compare them character by character. Both sit on `zoom.us` under `/oauth/`, and they differ only in the last path segment.